**I've got a call with a prospect tomorrow and haven't looked at the account. I was going to run /pipeline-review in Claude Cowork. Is that the right skill?**

Use `/call-prep` for that. Both skills come with the Sales plugin for Claude Cowork, but they do different jobs. `/call-prep` gets you ready for a sales call by giving you context on the account, research on the attendees, and a suggested agenda. `/pipeline-review` looks at pipeline health instead: it prioritizes deals, flags risks and produces a weekly action plan. For one upcoming conversation, `/call-prep` is the match. If an admin manages plugins in your organization, the Sales plugin may not be available to you yet.